# Decision guide: choosing a skill to create something with the Voiceflow plugin for Claude

Three skills in the Voiceflow plugin, which is listed in the Claude plugin marketplace, deal with making new things. A skill here is a named part of the plugin, described in the listing by the tasks it handles. The questions below match a situation to a skill.

**Is it a question about the product, or a broad task involving an agent or a website widget?**
The skill named voiceflow fits. It handles Voiceflow product and how-to questions, and it also covers building, customizing, deploying, inspecting and debugging agents and website widgets. The listing says that this skill cites current documentation for facts and passes tasks along to focused skills.

**Has the user said what they want to build?**
If so, voiceflow-build applies. The listing attaches that condition directly: "Use after the user describes what they want to build." Its scope is creating or extending Voiceflow agents and playbooks, picking the right architecture, and connecting routing and tools.

**Can an existing integration or one API request handle the logic?**
When neither can, voiceflow-functions is the skill to use. It creates or debugs Voiceflow function code, and its description also names sandbox behavior, fetch parsing, outputs and exit paths. If an existing integration or a single API request is enough, the condition that the listing sets for voiceflow-functions has not been met.